A tester at a tutoring company files a bug: the "ask about this lesson" box looks identical in every meeting, whether or not it can be used. The developer, Tomás, needs to know which situations his interface must tell apart.

In the Zoom Meeting SDK for Windows, AI Query is the AI Companion feature for asking questions about meeting content. According to the AI Companion example in the partner-built Zoom plugin, its state arrives through four callbacks on `IMeetingAICompanionQueryHelperEvent`:

- `onQueryStateNotSupported()`: the meeting doesn't support AI query.
- `onQueryStateSupportedButDisabled(IMeetingEnableQueryHandler*)`: supported but disabled.
- `onQueryStateEnabledButNotStarted(IMeetingStartQueryHandler*)`: enabled and ready to start.
- `onQueryStateStarted(IMeetingSendQueryHandler*)`: query is active and questions can be sent.

Tomás can give the box a different look in each callback and open it for typing only in the last.